`/context` and `/model` are two Claude Code commands for checking a session's state. `/context` inspects what is currently loaded into context, the text the model considers on a turn. `/model` shows the models available to the account and switches between them, and changing models mid-session does not lose the conversation.

```
/context
/model
```